**`top_p` has three rules on version `2023-06-01`**

`top_p` follows one of three rules in Claude API version `2023-06-01`:

- 0 to 1 on Claude Opus 4.6, Sonnet 4.6, Opus 4.5 and Haiku 4.5 without thinking.
- 0.95 to 1 on the same four models with thinking.
- Only 0.99 on Claude 4.7 and later models and Claude Mythos Preview.

Values outside these limits return a 400 error. The field's description allows 0.99 or more, yet Claude 4.7 and later models still reject a `top_p` of 1.